**How can I tell whether my engineers actually find Claude Code's suggestions useful?**

Look at the suggestion accept rate, also called the code acceptance rate, in Claude Code usage analytics. It is the percentage of Claude Code suggestions that your team accepts, so it shows whether people consider those suggestions valuable. It appears as an organization-level metric on the Usage tab, where data refreshes daily.

On Team and Enterprise plans, open Analytics > Claude Code. Team Owners and Primary Owners have access. So do Enterprise Owners, Primary Owners and Admins, with a Chat + Claude Code seat required on usage-based plans or a Premium seat on seat-based plans. In the Claude Console, users with the Admin, Billing or Developer role go to platform.claude.com/claude-code.